**What an owner sees before a proposal is submitted**

Submitting a grant or RFP response binds an organization to certifications, to a delivery obligation, and to reporting if the bid wins. The owner needs to see those commitments, along with the contents, the recipient and the due date, and then give explicit approval. That sign-off comes after the pre-submission check, and it is a requirement of grant-rfp-writer, the skill for such responses in Anthropic's Small Business plugin.